`budget` is an optional object on Claude Managed Agents session creation that places a hard dollar cap on the session's spend. Its shape is:

```
{type: "limit", max_list_cost: {amount, currency}}
```

The `amount` is expressed in cents, so "500" is $5. A budget can be set only when the session is created. After that it may be changed or removed, but a session created without one can never have it added.